"Which part of the Python client do I call, and is this stable yet?" asks the lead developer at a ski resort, who wants the lift-status assistant to keep chatting while a slow sync to the slope displays runs.

The feature that fits is async tools, part of Claude Managed Agents. Managed Agents is in beta, and its beta header is `managed-agents-2026-04-01`. In the Anthropic Python SDK, the calls sit under `client.beta`:

- `client.beta.agents.create` creates the agent along with its custom tool.
- `client.beta.sessions.events.send` delivers messages and tool results to a session.
- `client.beta.sessions.events.stream` reads the session's events.

With the latest SDK version installed and a session that has async tools turned on, sending a message looks like this:

```python
from anthropic import Anthropic

client = Anthropic()
session_id = "sesn_..."

client.beta.sessions.events.send(
    session_id,
    events=[{"type": "user.message", "content": [{"type": "text", "text": "Sync the lift displays."}]}],
)
```